**Q: I assumed the Sequence connector for Claude only shows invoices that have already gone out, not the pricing or schedule behind them. Is that the case?**

No, it also covers the billing setup. The Sequence connector lets Claude explore billing schedules, products and price lists to show how customers are billed. Five tools relate to this feature. For billing schedules there are `getBillingSchedule` and `listBillingSchedules`. For products there are `getProduct` and `listProducts`, and prices are covered by `listPrices`. So besides reviewing invoices, you can ask Claude in plain language about the schedules, products and prices in your Sequence account.